The result of a claude.ai Security posture control (a recommended setting or practice) is one of four values. `passed` means that the recommended value is met, or that an attestation (a person's recorded statement) of Completed or Accepted risk is in effect. `failed` means that the recommended value is not met or that the control is attested `control_failed`. `not_attested` marks a manual control with no attestation in effect. `descriptive` means not rated, even when attested, and covers information-only controls and controls that do not apply or could not be read.